The sales director at a wedding-planning software company proposes a perk: the company will host the storage for every venue group's retained Claude conversations, so clients have nothing to set up. Her cost estimate lists S3 fees and no staff time.

The estimate is missing a job. On an Enterprise Frontier Safeguards (EFS) platform on Amazon Bedrock, the party that holds an eligible end customer's S3 bucket and KMS key is also the party that reviews that customer's Safety Cases. Hosting every bucket means that the company reviews Safety Cases for every one of those venue groups.

The platform, here the software company, decides the holder separately for each eligible end customer. It could keep the bucket, key and review work for small venues, and have a large group hold its own bucket and key, which makes that group the reviewer.